Running `ant profile get --profile other-ws` displays the state of the profile called `other-ws` in the Claude Platform `ant` CLI. The `--profile` flag selects which profile to inspect, so replacing `other-ws` with another name shows that profile instead. A profile here means the named record of a sign-in, which keeps an organization and a workspace for later sign-ins.

```bash
ant profile get --profile other-ws
```